**Q: My Claude Code mod's pane shows up as a sidebar on my machine, but my teammate sees a box above the prompt. Did we break something?**

Nothing is broken. A pane is the region a mod opens to draw its interface, and it takes one of two forms depending on the terminal. In a wide fullscreen terminal, the pane is a sidebar beside the transcript. In any other case, it is a framed region above the prompt. Your terminal meets the wide fullscreen condition and your teammate's does not, so the same mod appears in different places. Both of you open it with the same call:

```javascript
await $.ui.open({ id: 'gallery', focus: true, closeOnEscape: true })
```